**Q: Does Anthropic have an example anywhere of talking to Claude out loud and getting a spoken reply quickly?**

Yes. The ElevenLabs <> Claude cookbook, in the `third_party/ElevenLabs` directory of the anthropics/claude-cookbooks GitHub repository, demonstrates how to build a low-latency voice assistant. It combines speech processing from ElevenLabs, a provider of speech-to-text and text-to-speech APIs, with responses generated by Claude. The approach is progressive: the cookbook optimizes the assistant step by step for real-time performance, using streaming to cut latency, which is the delay before the user gets a response.